When a conversation that began on OpenAI is continued on Claude, some of what the earlier assistant turns held drops out without being used. Ordinary wording survives, whether stored as string content or as `text` parts. A recorded refusal or audio does not, because Anthropic's OpenAI SDK compatibility layer ignores three items on `assistant` messages: the `audio` field, the `refusal` field, and content parts whose type is `refusal`.